Which lines of an inherited system prompt inflate the bill on Claude Opus 5? Anthropic's August 2026 support-desk test, covering 44 tickets, measured the saving from deleting individual patterns that are common in prompts written for older models (Claude Opus 4.8 and Claude Sonnet 4.6). Two deletions showed large cost effects. One lowered the per-ticket cost by a third, and the other came close to that. The first was "verify twice," and the second was "be maximally thorough."